# How to move MCP Inspector secrets from a file back to the OS keychain

The MCP Inspector keeps credentials in a secret store that is separate from its server list, `mcp.json`. On a Linux machine without libsecret or a running Secret Service, it falls back to a file store, `~/.mcp-inspector/secrets.json` by default, which is unencrypted unless you supply a key. These steps move that file into the keychain.

1. Install libsecret, or start a Secret Service such as `gnome-keyring`.
2. Start the Inspector again. It selects the keychain and moves the file's contents into it.
3. Check whether the file is gone. The Inspector deletes it only after every entry is accounted for, and it leaves a file that it can't decrypt where it is.

When the keychain and the file both hold a value for the same entry, the keychain's value is kept.

You can also request the keychain explicitly, which triggers the same hand-off:

```bash
MCP_INSPECTOR_SECRET_STORE=keyring mcp-inspector
```

The move runs in one direction. Setting the variable to `file` or `memory` never copies anything out of the keychain.

**What moves and what stays.** A confidential OAuth client's `oauth.clientSecret` lives in the secret store and not in the catalog file, so it travels with the hand-off. A static client's ID is set separately in `oauth.clientId`, and the requested scopes in `oauth.scopes`, as a single string.

The `headers` field, a flat object of HTTP headers for an SSE or Streamable HTTP server, is untouched by all of this. It is saved in `mcp.json` exactly as written, so a credential placed in a header remains in that file whichever store is active.